**When a `failed` result takes effect (Claude API)**

A `failed` result tells Claude that an async tool call, a call whose work continues after its first result, has ended early. How it is delivered depends on the state of the conversation. If the application has stopped work on the conversation, no request is needed: the result sits in `messages` and takes effect the next time the conversation is sent. If only one call is ending and the conversation goes on, include the result in the next request.